Advantage Solutions, as it scales Claude Enterprise from a pilot to thousands of users, keeps workforce operations as its largest area of focus, according to Anthropic's case study. The company, whose frontline teammates demo products and restock shelves, also intends to apply Claude to operational opportunities across the business.